**Comparison: single-incident diagnosis and batch mode**

The breakdown-diagnosis skill in Claude for Manufacturing, a plugin in Anthropic's anthropics/claude-plugins-official repository, can be run in two ways.

| | Single incident | Batch mode (Step 9) |
|---|---|---|
| Question | "what is wrong with this machine right now" | Which machines are hurting the plant most |
| Scope | One failure | All assets |
| What is ranked | Candidate causes | Assets, as a "bad actor ranking" |
| Ordering | Likelihood | Total downtime minutes and failure frequency, both |
| Reference file | `reference/evidence-sources.md` for the evidence steps | `reference/bad-actor-mode.md` |

The skill says that batch mode answers a different question from the incident diagnosis, and gives that as the reason it is a mode of this skill rather than a separate report.

The bad actor ranking is the one output tied to batch mode. The skill's other outputs are ranked candidate causes (evidence, what to check first, expected fix, repair path), the prior work orders and close-out notes cited for each cause, a summary of what the sensors showed or failed to show, a proposal to adjust the preventive maintenance (PM) plan, a downtime record, the maintenance section of the Operations command-center page as an artifact the user places, and a figures block.

The figures block is mandatory whenever the output states a count, duration, ratio or absence. Each record count, each "N of M notes were usable" and each "no history found" is entered there beside the query that produced it, and the prose quotes from the block. If a document search comes back empty, Claude is to report the item as "not found by search" rather than claim that it "does not exist."